Quoting a make-to-order job, writing up a nonconformance or an 8D, diagnosing a breakdown and reporting the morning numbers are plant tasks that one Anthropic plugin has skills for. That plugin is Claude for Manufacturing, found in the claude-plugins-official repository on GitHub. Anyone adopting it should note its stated status, which is a reference implementation supplied AS IS with no warranty and without active maintenance or monitoring.